**Q: I inherited our Claude admin role last week. Can I check IP restrictions, SCIM and desktop extension limits without clicking through the console?**

One Compliance API call covers them: `GET /v1/compliance/organizations/{organization_id}/settings`, where `organization_id` is the organization's UUID.

`ip_allowlist_enabled` (admin setting "IP allowlist") reports whether access is limited to the addresses in `ip_allowlist_ip_ranges`, so read that second setting for the addresses themselves. `directory_sync_enabled` reports whether directory sync, known as SCIM, is on. `desktop_extension_allowlist_enabled` (admin setting "Desktop extension allowlist") reports whether members can install only the desktop extensions on the organization's allowlist.

These are enforced values after all policies apply, so they may differ from the admin console.